# How to ask Claude for Android your first health question

Claude for Android can analyze your fitness data through Health Connect, Android's centralized platform for health and fitness information. Before you start, confirm that you qualify. Health features are in beta, available only on Pro, Max, and Ultra plans, restricted to users in the US, and dependent on Android 14 or later.

1. **Get Health Connect.** If it isn't set up on your phone yet, open your device settings to find it, or install it from the Google Play Store.
2. **Ask a question about your data.** Two good openers are "How active have I been this week?" and "Show me my sleep trends."
3. **Wait for the access request.** Health Connect requires permission. If you haven't granted it already, Claude asks for the specific health data categories that it needs.
4. **Choose what to share.** The Health Connect permissions screen appears, and you select exactly which data types Claude may read.
5. **Read the answer.** Claude analyzes the shared data and reports insights, often with charts that make trends easier to follow.

To change your selection later, go to Settings > Apps > Health Connect > App permissions > Claude. Health access is kept apart from Claude's other app permissions. Location and Maps, for example, also requires permission, which Claude requests when it needs to access your location. (The location tool is not currently available to members of Team or Enterprise plans.)

Treat the results as information about your own patterns. Claude is not a medical device and cannot provide medical guidance, so always consult a licensed professional.